Prompt caching lets an organization process more input on the Claude API while its rate limit stays the same. Take a limit of 2,000,000 input tokens per minute (ITPM) and an 80 percent cache hit rate: 2M uncached tokens fill the limit, 8M cached tokens do not count toward it, and the effective total reaches 10,000,000 tokens per minute. The cached share still costs money. It is billed at the cache read rate, a fraction of the base input price that differs by model.